**Post-incident review: a nightly PHP job that never finished its Managed Agents run**

*Background.* A nightly PHP script follows a Claude Managed Agents session (a beta API, reached through `$client->beta`) over its server-sent event stream. Nobody watches the run. The script's container restarted mid-session, and the recovery code failed twice.

*First failure.* The recovery path called `streamStream()` with PHP's default PSR-18 HTTP client. That client buffers responses, and the session event stream is open-ended, so the call never returned. The fix gives the stream call its own streaming Guzzle transporter. Other calls keep the default client.

```php
$streamingClient = new GuzzleHttp\Client(['stream' => true]);
$stream = $client->beta->sessions->events->streamStream(
    $session->id,
    requestOptions: ['transporter' => $streamingClient],
);
```

*Second failure.* With the stream working, the job still waited for hours. A tool call with permission `ask` had been issued during the restart. A stream delivers only events that occur after it opens, so the script never saw that call, and the session stayed paused.

*Changes made.*

1. Recovery now opens the stream and only then calls `$client->beta->sessions->events->list($session->id)`. Live events accumulate in the open stream while the history is read, and events present in both are dropped by event ID.
2. The history is scanned for any `ask` call that has no confirmation and no result. Such a call is still paused and gets an allow or deny answer, exactly like one seen live. This job is unattended, so it answers deny.
3. A `session.status_idle` event with stop reason `requires_action` no longer counts as completion. It means the session is waiting on our code, so the script keeps streaming and answers each paused call at that call's own event.